**Writing a short design doc on monitoring Claude Code. How would you rank the options by detail versus effort?**

Think of three options, with the Claude Code Analytics API in the middle.

The Analytics dashboard in the Claude Console is the basic one, and it shows less detail than the API. The OpenTelemetry integration is the more complex one. The Claude Code Analytics API gives more detail than the dashboard without that complexity: an HTTP call to `/v1/organizations/usage_report/claude_code` returns daily aggregated usage metrics that you can feed into custom dashboards.

Your doc should list the API's conditions too. It requires Admin API credentials, it returns one day at a time, and its metrics can arrive up to 1 hour late.